A backend developer is writing a loop that gathers every project label name in his Claude Enterprise organization. His first draft decides it is finished by guessing: it stops whenever a batch looks short.

The response of List Project Tag Keys (`GET /v1/organizations/apps/project_tag_keys`) in the Claude Admin API gives a direct signal. It has two fields. `data` is an array of `BetaProjectTagKey` objects, the tag keys on that page, ordered newest first. `next_page` is an opaque cursor for the next page, and it is `null` when there are no more results.

His loop should collect `data`, stop when `next_page` is `null`, and otherwise send the cursor unchanged as the `page` query parameter, with the same `include_archived` value as before. The API is in beta for eligible Claude Enterprise organizations and requires the header `anthropic-beta: ce-project-tags-2026-10-09`.